Any chatbot is suitable for hands-on practice, so a learner who uses a tool other than Claude.ai can still take part, even though Claude.ai is what appears in the examples. Access to some AI chat tool is recommended for this practice in the Claude Academy course AI Fluency for students.